Retrieval Augmented Generation, usually shortened to RAG, lets Claude draw on an organization's internal knowledge bases or customer support documents when it answers a question. Claude performs well on a wide range of tasks, but it may struggle with queries tied to one company's unique business context. RAG addresses that gap, and it significantly improves Claude's ability to answer domain-specific questions.